**Without a CMMS connection, is it really enough for the technician to just tell Claude what was done on the machine recently?**

Yes. In the breakdown-to-next-report skill of the Claude for Manufacturing plugin, any one of three mitigations satisfies step 2, the step that reads the evidence, when no CMMS connector is live. The technician can trigger an on-demand export, someone can paste or upload the work orders for that asset, or the technician can simply describe recent work in conversation. The skill calls all three cheap and says the chain should be built so that a single one is enough. They matter because a nightly export lacks the tickets nearest to the breakdown.